**Q: I assumed that creating an MCP tunnel on Claude Platform means Anthropic runs my MCP server for me. So where do I upload the server code?**

Nowhere, because a tunnel doesn't host anything. An MCP tunnel (in research preview on Claude Platform) routes traffic to MCP servers that are already running in your private network. Having one or more of those servers up is a prerequisite, and operating them stays your job.

What you create in the Claude Console is the tunnel, with its automatically assigned domain such as `abcd1234.tunnel.anthropic.com`. Inside your network you then run the tunnel stack, deployed with Helm or Docker Compose, in addition to your MCP servers. If you have no MCP server yet, deploy one in your network first.